A game developer on Windows wants to let an automated agent run commands in her project, and asks what would actually stand between those commands and her own files and network.

Anthropic Sandbox Runtime (srt) supports Windows at alpha stage. The sandboxed process does not run as her; it runs under a dedicated local user account named `srt-sandbox`. Three native Windows mechanisms isolate it from the calling user. A Windows Filtering Platform (WFP) egress fence, keyed on the account's SID (its security identifier), restricts outgoing connections. A write-restricted token limits what the process may write. Explicit ACEs, the access control entries attached to files and folders, grant or deny the sandbox access to the filesystem paths she configures.

Because support is alpha, the srt README also lists known limitations for Windows.